Which instructions should be trusted when two descriptions of an Anthropic SDK major-version upgrade do not match? The rule is fixed: the change list kept in the SDK's own GitHub repository takes precedence, since it is the authoritative one. The other description comes bundled with the claude-api skill and serves as the executable form of the upgrade. Its path is `{lang}/claude-api/sdk-upgrade.md`, with the SDK language in place of `{lang}`, and it yields to the repository guide in any conflict.